**What exceptions can the Python Agent SDK throw?**

*Writing error handling and want the class names.*

The Claude Agent SDK for Python exports these from `claude_agent_sdk`. `ClaudeSDKError` is the base error. `CLINotFoundError` means Claude Code isn't installed, and `CLIConnectionError` signals connection issues. `ProcessError` reports that the process failed, with the exit code available as `e.exit_code`. `ResultError`, a subclass of `ProcessError`, is for a run that ended with an error result. `CLIJSONDecodeError` covers JSON parsing issues.

```python
from claude_agent_sdk import (
    ClaudeSDKError,
    CLINotFoundError,
    CLIConnectionError,
    ProcessError,
    ResultError,
    CLIJSONDecodeError,
)
```